A developer at a market research firm builds a general activity browser for administrators. She adds a view for consent events and writes a branch for entries with no organization, because other event types sometimes arrive that way. The branch never runs, even on old data.

The Compliance API Activity Feed applies a specific rule to consent activities, whose types are `user_consent_recorded` and `user_consent_revoked`. It returns them only if they have an `organization_id`. The date of recording makes no difference, so widening the `created_at` window on `GET /v1/compliance/activities` will not surface consent entries that lack one.

She can group the consent view by `organization_id` and remove that branch there. The rest of the browser still needs null handling for account-level types such as `user_logged_out`.